Fast mode sits at the very end of the list of Claude Platform cost levers, which Anthropic orders by what to try first. The placement follows from what it delivers: speed, and no savings. Tokens in fast mode bill at twice the standard token prices, and in return output arrives at up to 2.5x higher tokens per second. Quality is unaffected. When pricing a request, a `usage.speed` value of `"fast"` in the response means that the fast mode rates apply.